After a switch from Claude Haiku 4.5 to Claude Opus 5.6, large images may consume up to about three times as many visual tokens, the 28×28-pixel patches Claude processes; a 3840x2160 px image goes from 1,560 to 4,784. The extra detail helps with dense documents, screenshot understanding and computer use. For work that does not need it, sending smaller images keeps token costs down, and resizing before upload also cuts latency and eases coordinate-based workflows. The increase comes from the high-resolution tier of Claude 4.7 and later models.